The Usage and Cost Analytics API is a beta API from Anthropic that reports two kinds of figures: token usage and cost. It covers organizations on Claude Console and organizations on Claude Enterprise, and both use the same endpoints to get their reports. Anthropic made it available in beta on October 29, 2026.